Consistency across SDKs applies to behavior, while form follows each language. A contributor keeps retry rules, defaults, credential precedence, environment variables, wire values, and the names of helpers and options the same as in the other SDKs. API shape, structure, and naming style come from the language being written. Any divergence is explained in the PR description and kept out of code comments. This division is one of the library design rules in `CLAUDE.md`, the contributor guide for anthropic-sdk-typescript.